A customer success manager shares a Common Room workspace with many colleagues. She asks Claude which accounts haven't engaged in 90 days, without saying whose accounts she means, and wonders how wide the search will be.

The Prospector usage guide in the Common Room plugin, a partner-built plugin in the anthropics/knowledge-work-plugins repository, sets a default for this. Her question concerns `Organization` records, the accounts already in the workspace, which support segment-based filters. When querying `Organization` records, the guide tells Claude to scope to the user's segments, called "My Segments", by default. It lists failing to do so among its common pitfalls. Under that default, her query covers the accounts in her own segments. The guide states this rule for `Organization` queries; net-new `ProspectorCompany` records accept only firmographic and technographic filters.